**Python exceptions in MCP tools**

Python exceptions are how a tool signals an error when it is built with the MCP Python SDK, the official library for Model Context Protocol (MCP) servers in Python. Error handling in the SDK integrates with normal exceptions, so a tool function raises one as any other function would. A tool that looks up `doc_id` in a dictionary named `docs` can raise the built-in `ValueError` when the ID is not found:

```python
if doc_id not in docs:
    raise ValueError(f"Doc with id {doc_id} not found")
```